To leave Claude Desktop users with Claude Code while turning off chat and Claude Cowork together, an admin sets `desktopHome` to `off`. Anthropic's Claude changelog describes this value in its entry on unified Claude, the combined chat and Cowork message box. By contrast, for organizations on Amazon Bedrock, Google Cloud, or Microsoft Foundry, leaving `desktopHome` unset reads as `standard` and turns unified Claude on.